Partial text shown from a Claude Managed Agents live preview needs two exits. In the usual one, the complete message arrives as a buffered `agent.message` whose `id` matches the preview, and its content takes the place of the discarded fragments. In the other, an error or interrupt ends the turn and that message may not come at all, so the client shuts the leftover preview on seeing `span.model_request_end`, which is still delivered. Together these make up the reconcile half of the accumulate-and-reconcile pattern.